The `page` cursor on Claude Managed Agents (beta) list endpoints fixes one setting and leaves the others open. `order`, the `asc` or `desc` sort direction, must match the request that produced the cursor, and a mismatch returns 400. Filters and `limit`, the maximum number of items per page, can differ from one paginated request to the next. A client may therefore send a cursor with a larger `limit` than the one used in the previous call.